# Troubleshooting a Prompt Evaluation Workflow for Claude

A prompt evaluation workflow sends test inputs through a prompt to Claude and scores the responses. The entries below cover setups that depart from the typical process.

**The test inputs look nothing like real traffic.**
Check how the eval dataset was chosen. The dataset is the collection of sample inputs inserted into the prompt template, and its purpose is to stand in for the kinds of questions or requests the prompt will meet in production. Replace or supplement unrepresentative records with ones that match real usage.

**The grader receives only Claude's answer.**
The grader, which is the step that assesses response quality, is meant to examine the original question along with the response. An answer such as "2 + 2 = 4" is judged in light of the question "What's 2+2?". Pass both parts of each pair.

**Nobody agrees on what a score means.**
Settle on the scale before reading results. The usual range is 1 to 10, with 10 reserved for a perfect answer and lower values marking room to improve. In an illustrative grading of three responses, a 9 denotes a very good answer and a 4 denotes one that needs work.

**Prompt edits are still accepted because they feel better.**
The workflow exists to take guesswork out of prompt engineering. If revisions are merged on impressions, the team cannot distinguish a true improvement from a mere variation. Run each revision through the full evaluation and let the scores show whether it helped.